**Capacity planning question: our Claude Opus 4.7 workload runs under a Priority Tier commitment. What do I put in the plan for Claude Opus 5.6?**

Build the plan without Priority Tier. If you have a Priority Tier commitment and are migrating to Claude Opus 5.6 from Claude Opus 4.8, Opus 4.7, Opus 4.6, Opus 4.5 or Opus 4.1, size your capacity on the new model without counting on it. Teams on those models with no commitment can skip this step. A related item belongs in the same plan if your volume is large: on the Claude API, move heavy traffic to Claude Opus 5.6 gradually, whichever model you are leaving.